On the first morning after setup, an operations manager looks for the comparison with last week and finds none. Her report was produced by morning-plant-pulse, a skill in Anthropic's Claude for Manufacturing plugin, which is a reference implementation and not actively maintained. The skill stores one day record per production day, and both the week-over-week movers and the Trend panel of the Operations Command Center dashboard are built from those stored records. When no stored day records are available, the skill tells Claude to skip the week-over-week comparison, and the trend panel says there is no history yet. On a first run the skill also has Claude back-fill whatever the exports fully cover; week-over-week is skipped rather than shown empty when there is nothing to back-fill.